**Q: I maintain an MCP client built against spec version 2026-07-28. Can I assume an authorization extension's version always lines up with the core spec's version?**

Don't count on it. Authorization extensions are optional add-ons that define additional authorization mechanisms for the Model Context Protocol (MCP). The 2026-07-28 authorization specification says that they follow the core MCP versioning cycle but may adopt independent versioning as needed.

In practice, an extension can move in step with the core protocol, yet it is free to be versioned separately. Check the version of each extension that you adopt instead of inferring it from the core protocol version. The supported extensions are listed in the MCP Authorization Extensions repository at https://github.com/modelcontextprotocol/ext-auth.